**Files.com in the Claude Marketplace**

Files.com appears in the Claude marketplace under the tagline "The Secure File Orchestration Platform". Its offering there is an MCP connector, the link that brings a user's Files.com site into Claude and gives Claude a set of named tools for acting on that site.

The marketplace listing describes the purpose of the connector with five verbs. According to the listing, the connector makes it easy to find, access, upload, organize and share business-critical files, and to do so directly from an AI workflow.

Access follows the rules that the Files.com site already has. The connector uses the existing Files.com permissions and access controls of the user, which means that Claude can only work with the files and folders that the connected account is authorized to use. A folder that lies outside the authorization of that account also lies outside what Claude can work with through the connector.

Among the listed tools, four have names that refer to files or folders:

- `Find_File`
- `Copy_File`
- `Delete_File`
- `Create_Folder`

Each name joins an action to an object with an underscore. Three of the four act on a file, with the actions Find, Copy and Delete, and the fourth applies Create to a folder. The limit set by the connected account applies to the files and folders that Claude handles with these tools.